`AnthropicException` is the catch-all class of the Claude C# SDK, and it has two gaps: a client timeout and a connection dropped in mid-stream. Those arrive as .NET's `TaskCanceledException` and `IOException`. The catch-all in the Python and TypeScript SDKs, `APIError`, has one gap. It takes in error responses, error events in a stream, client timeouts, and connection failures before a response arrives, but not a dropped stream.